Noor maintains a ticket-triage agent that normally runs unattended and refuses anything needing approval. For hard tickets, she switches it mid-session to drafting a plan and expects a support engineer to answer its requests.

Her Python agent uses the Claude Agent SDK. It starts in the `dontAsk` permission mode, which denies calls that would show a permission prompt, and it later changes mode on its `ClaudeSDKClient`:

```python
await client.set_permission_mode("plan")
```

The starting mode matters for some sessions. In sessions whose behavior changes on February 16, 2027, entering `plan` mode from `dontAsk` mode means Claude Code can deny calls that would otherwise reach the `canUseTool` callback, the function that handles calls needing approval. In those sessions Noor can't count on the engineer seeing each request after the switch, so her agent has to expect denials during planning.